Elena needs a readable summary of the rule decisions on a library's lending system to share at a staff meeting. Her laptop has no Python installed, and she fears the review will break at the end.

The `modernize-review` command of the code-modernization plugin for Claude Code writes `analysis/$system/RULE_REVIEWS.md` from the JSON file of answers, `RULE_REVIEWS.json`. It contains a short paragraph and then a table, `Rule | Verdict | When | Title | Note`, sorted by rule number. The command next refreshes the report, with `$system` as the system's name:

```
python3 "${CLAUDE_PLUGIN_ROOT}/scripts/build_report.py" $system
```

That refresh is a convenience. If it fails or `python3` is missing, the command says so in one line and carries on. The Markdown summary Elena wants is written before the refresh is attempted.